**Why to check `archived_at` after adding a project tag value**

Re-adding an archived value to a project tag key does not unarchive it in the Claude beta API. Any value already on the key's list comes back exactly as it was, archived state included, which is why the response's `archived_at` field should be checked. This behavior belongs to Add Project Tag Value, `POST /v1/organizations/apps/project_tag_keys/{project_tag_key_id}/values`. Reading the key's values uses `GET` on the identical path, List Project Tag Values, which sorts them by each value's lower-case form.